**A 400 response for a Claude Tag Bundle managed in claude.ai**

An HTTP 400 after an attempt to change a Claude Tag Bundle's Plugins through the Claude API can come from the Bundle itself. When the Bundle is one of those managed in claude.ai, the update is refused with that status. Other causes of a 400 exist, such as adding a Plugin unavailable to the organization. The method that behaves this way is the beta Update Bundle Plugins endpoint.